Menus at a restaurant group live as text files, one per location. The developer's current method has Claude print a complete new menu, which a script copies over the old one even when only a price changed.

The Claude API text editor tool (`text_editor_20250728`) allows finer changes. Claude requests an edit in a `tool_use` block, and `tool_use.input.command` names one of three file-changing actions, each with its own inputs:

| `command` | Inputs | Menu example |
|---|---|---|
| `create` | `path`, `file_text` | Write a new brunch menu |
| `str_replace` | `path`, `old_str`, `new_str` | Change one price |
| `insert` | `path`, `insert_line`, `insert_text` | Add a dish after a given line |

The application performs the edit and sends back a `tool_result`. Before any command runs, it resolves `path` to its canonical form and confirms that it lies within a fixed project root, here the menus folder. The value is untrusted model output, and a request that escapes the root is rejected.